**The feed digest seems to be filtering badly for us: too much noise in some places, too little in others. Will reg-feed-watcher adjust its own filter?**

It won't. Changing the materiality threshold, the setting that determines how regulatory items are tiered, is explicitly outside what the reg-feed-watcher skill does in Anthropic's claude-for-legal regulatory-legal plugin. The skill reads that threshold from configuration and applies it to the items it pulls. When the filter is wrong, the fix is yours to make, by editing this file:

```
~/.claude/plugins/config/claude-for-legal/regulatory-legal/CLAUDE.md
```

The same file holds the watchlist of regulators and the feed configuration that the skill loads when it runs.